**Q: What is the config-guide skill in the claude-tag-troubleshoot plugin?**

It is a reference guide for configuring @Claude agents. @Claude is the agent that responds when you tag `@Claude` in a connected chat surface, backed by remote Claude Code sessions. The config-guide skill ships as part of the claude-tag-troubleshoot plugin, which lives in the GitHub repository anthropics/claude-tag-plugins.

Eight subjects fall within its coverage: agents, agent scopes, identity profiles, presets, connections, rules, GitHub repositories and custom instructions. Beyond describing those objects, config-guide explains the inheritance model, meaning how settings pass from one layer of configuration to the next, and it sets out configuration best practices.